**Q: Someone told me Claude Fable 5 worked eight hours straight on a task while a Cognition exec slept. Is that accurate?**

Yes, that is what Silas Alberti, SVP of Research at Cognition, described. On some tasks he told Claude Fable 5 before bed to keep working and not stop until he woke up. "And then I wake up, and it's been working for eight hours straight and actually making real progress. I hadn't seen that before," he said. Alberti named this horizon, meaning how long the model can be self-sufficient, as the biggest thing his team noticed. He placed the jump in a small class of true step changes that come roughly once a year.